The breakdown-diagnosis skill in Claude for Manufacturing requires a template check before any close-out note is cited. A CMMS (computerized maintenance management system) lets technicians pick a stock phrase when they close a work order, and many do. Claude is therefore told to group notes by exact text and count how many makes and models each group spans. If the record has no model column, the model is taken from the asset name, and Claude says that it did so. The grouping runs in code and is printed, so the cited set stays identical on every run over the same data.